A `PairedDelta` in the claude-api skill's hillclimb eval reports (state schema v2) is calculated case by case. A rep is one repetition of a case, and a variant is one version under evaluation. The steps are:

1. Select each case that is present in both the variant and the reference.
2. For that case, take the mean across the variant's reps and subtract the mean across the reference's reps.
3. Compute a confidence interval over the resulting per-case deltas.

The interval is therefore built from one delta per shared case.